# Worked example: republishing a remote server's metadata in the MCP Registry

A team runs a remote Model Context Protocol (MCP) server at `https://api.myservice.com/mcp/v2.1` and wants it in the MCP Registry. They expect to reword the `description` a few times while the URL stays put.

**Base number.** For a remote server that has an API version, the `version` in `server.json` should align with that API version. API v2.1 gives `2.1.0`.

**The constraint.** Published metadata is frozen, including the version string, and no two publications of the server may share a version. Each rewording is therefore a new publication with a new string.

**The approach.** Semantic prerelease versions suit repeated publications in which the package or remote URL does not change. Prereleases such as `2.1.3-alpha`, `1.0.0-beta.1` and `3.0.0-rc.2` are as strongly recommended as a regular semantic version like `1.0.0`. The team starts with this excerpt:

```json
{
  "version": "2.1.0-1",
  "remotes": [
    {
      "type": "streamable-http",
      "url": "https://api.myservice.com/mcp/v2.1"
    }
  ]
}
```

The next rewording goes out as `2.1.0-2` with the same `remotes` entry.

**The order matters.** Semantic versioning sorts a prerelease before the regular version it belongs to. Had the team published `2.1.0` first and `2.1.0-1` afterwards, the second publication would not have been marked "latest".

**A caveat.** The MCP Registry is in preview, and breaking changes or data resets are possible until general availability. If the team hits a problem, the place to report it is the GitHub issue tracker at github.com/modelcontextprotocol/registry/issues.